Each time Devon writes up a customer call, he pastes the same six steps from a notes file into Claude: list attendees, pull out objections, end with next actions. His sales manager, meanwhile, wants a ready-made setup suited to the job, with app connections included.

The unified Claude experience, which puts chat and Claude Cowork in one conversation, has a feature for each of them. Devon needs a skill: a written description of how he likes a task done. Once it's in place, Claude follows those steps whenever that task comes up. His manager is describing a plugin, which bundles skills and connectors for a role. Connectors link Claude to apps such as Gmail or Slack.

Both are managed from **Customize** in the sidebar, or from **Plugins** or **Explore** if the sidebar shows one of those instead. People can write their own skills and build their own plugins.